**Requesting only relevant information from Claude's financial integrations**

Requesting only relevant information is a core prompting principle for financial analysis with Claude. The financial integrations that Claude uses can pull datasets covering hundreds of metrics across many years. Asking for all of it wastes time, increases processing complexity and makes it harder to focus on what matters. The principle sets an order of work: settle the analytical objective first, then request only the data that directly supports that objective.